**Two Secrets, two update procedures**

An MCP tunnel on Claude Platform (research preview) that is installed with the Anthropic Helm chart and provisioned manually, without programmatic access, depends on two Kubernetes Secrets that the operator creates. In this passage they are named `mcp-tunnel-cert`, which holds the server certificate and key, and `mcp-tunnel-token`, which holds the tunnel token. They reach the running pods in different ways.

*The certificate reloads itself.* Manual mode has no renewal CronJob; only programmatic access gets automatic renewal. The operator signs a new certificate from the `mcp-tunnel/` directory saved at install time, using the existing certificate authority (CA) and not a regenerated one:

```bash
export TUNNEL_DOMAIN=YOUR_TUNNEL_DOMAIN_HERE
openssl req -new -key data/tls.key -out /tmp/server.csr \
  -subj "/CN=${TUNNEL_DOMAIN}"
openssl x509 -req -in /tmp/server.csr \
  -CA data/ca.crt -CAkey data/ca.key -CAcreateserial \
  -out data/tls.crt -days 90 -extfile data/tls.ext

kubectl -n mcp-tunnel create secret generic mcp-tunnel-cert \
  --from-file=tls.crt=data/tls.crt --from-file=tls.key=data/tls.key \
  --dry-run=client -o yaml | kubectl apply -f -
```

The procedure ends there. The tunnel's proxy hot-reloads the certificate from the Secret mount, as it also does after an automatic renewal, so the Deployment keeps running. In either mode, watching the expiry date and confirming that renewal finished is the operator's job.

*The token needs a rollout.* After **Rotate token** is clicked in the Claude Console, the Secret update is followed by a restart:

```bash
kubectl -n mcp-tunnel create secret generic mcp-tunnel-token \
  --from-literal=tunnel-token='eyJ...' --dry-run=client -o yaml | kubectl apply -f -
kubectl -n mcp-tunnel rollout restart deploy/mcp-tunnel
```

Both commands should run promptly, because the previous token stopped being valid at the moment of the click.